**Where do I create an environment key for my own workers?**

*I've been clicking around the Claude Console trying to make an environment and key for workers that talk to our self-hosted Managed Agents server. Am I in the wrong place?*

You are. For your own workers on a self-hosted Claude Managed Agents server, create the environment and its environment key with the admin CLI, `cma-server-admin`, rather than in the Claude Console. The CLI sits at the top of the release archive, so run it from there:

```bash
echo "$ANTHROPIC_API_KEY" | ./cma-server-admin bootstrap \
  -base-url http://127.0.0.1:8400 -name my-env -key-file -
```

Here `ANTHROPIC_API_KEY` holds your server API key. The address shown suits workers on the machine that runs the quickstart stack.